**Rolling out a plugin through both routes**

Organization settings on claude.ai and Claude Code managed settings can be used together for one plugin. A Team or Enterprise organization should use both when the plugin is meant for people in chat and Cowork and also for developers whose Claude Code sessions don't sync from a claude.ai account. Organization settings put the plugin on members' accounts, and managed settings have Claude Code install it on developers' machines.